**Claude Tag channel lookup returns nothing**

*Q: The channel definitely exists in Slack, but this Python call gives me an empty `page.data`. What now?*

```python
page = client.beta.organization.claude_tag.slack_channels.list(
    slack_workspace_id="T01ABCD2EFG",
    slack_channel_id="C05HJKL6MNP",
)
```

A: When a lookup by Slack IDs comes back empty, set up the channel in the Claude Tag API. Setup gives it an `slch_` ID, the identifier that settings updates use. One check comes earlier if your company runs a Slack Enterprise Grid: look for the channel under the Grid's ID first, and set it up only if that search finds nothing either. The Claude Tag API is in beta and open only to Claude Enterprise organizations.